**A failed run came back with `unknown_error`. Is that a real value, or did my client mangle the response?**

It's real. A failed deployment run in Claude Managed Agents (beta, header `managed-agents-2026-04-01`) has an `error` whose `type` explains why session creation was rejected, and `unknown_error` is one of those types. Others include `session_rate_limited_error` and the resource errors `environment_archived_error`, `agent_archived_error`, `vault_not_found_error` and `vault_archived_error`. A run that can't have async tools fails with `session_creation_rejected_error`.

Give `unknown_error` its own branch in your handling and log the message alongside it. In Python:

```python
for run in client.beta.deployment_runs.list(deployment_id=deployment.id, has_error=True):
    if run.error.type == "unknown_error":
        print(run.created_at, run.error.message)
```